**Which failures does the message thread helper recover from, and which not?**

Automatic recovery in Anthropic's SDK helper for message threads (beta, Claude Messages API) covers three errors: on `thread_not_found`, `thread_already_continued` or `thread_continue_in_flight` it replays the full conversation once. A stream that breaks partway through a reply is different, because no retry happens. Application code has to notice the drop and ask for that turn again. The way to ask is to invoke the helper's send method and pass it no messages.